The developer of a furniture-assembly helper on Claude Opus 5.5 reads through his request code, sees that it never touches old messages, and prepares to declare it unaffected by the upgrade. Two details remain. Product photos are referenced by URLs whose images the catalog team replaces, and all traffic passes through a company proxy.

Both matter for preserved thinking on Claude Opus 5.5. The Claude API checks a replayed `thinking` block against the system prompt, tool set and messages that came before it. If the bytes behind a URL change, or a proxy alters the request, the integration has edited what the check compares without any line of application code doing so.

When deciding whether a harness needs migration, such indirect edits count just as direct ones do. He can stop only once he knows that neither the photos nor the proxy change earlier turns, the system prompt or the tools.